**A plugin became pinned with no API call**

An integration may find that an organization-owned Claude Enterprise plugin now shows `served_version_pinned` as `true` in the Plugins API and serves a new version, although the integration chose nothing. Pinned means the served version no longer simply follows the newest one. One explanation, with content scanning on, is that a member or an administrator published a version into the previously unpinned plugin. Once such a publish goes through, that version is served and pinned together.